Auto mode in Claude Code runs a safety check on actions, and these failures of that check are classed as server errors: `<model> is temporarily unavailable, so auto mode cannot determine the safety of...`, `Auto mode could not evaluate this action and is blocking it for safety`, `Not run · auto mode's check had no usable answer` and `The action didn't run because the conversation is too long for auto mode's safety check`. In the first message, `<model>` stands for a model name.